**Which sign-in methods to enable on a mail server for risk detection email**

A mail server that offers neither `PLAIN` nor `LOGIN` sign-in leaves a self-hosted Claude Managed Agents server with no method that it can use. Enabling either one on the mail server, followed by a restart of the Managed Agents server, is the remedy. To confirm that this is the trouble, look in the server log or the `check-mail` output for `the server offers no sign-in form this sender can use`.